A finance manager at a retail chain is reviewing a request from the product team to pay for Claude. The company has spending commitments in place, and he wants to know two things: whether a new vendor's bill will start arriving, and whether the money will count toward what was already promised.

For the Claude Platform on AWS, which gives AWS customers access to the full set of Claude Platform features, billing runs through a single AWS invoice. That invoice fully retires against the customer's existing commitments, an arrangement that Anthropic calls commitment retirement. The finance manager would therefore see the charges on an AWS invoice, and they would count in full against the commitments the retailer already has. Anthropic described this billing when the offering became generally available on May 11, 2026.